Kwame, a junior developer at a logistics firm, is shipping to production for the first time. His senior colleague is on leave, and he asks himself what has to be true before he starts.

The Pre-Deploy part of the checklist generated by `/deploy-checklist`, a skill in Anthropic's Engineering plugin, answers with seven items:

```markdown
### Pre-Deploy
- [ ] All tests passing in CI
- [ ] Code reviewed and approved
- [ ] No known critical bugs in release
- [ ] Database migrations tested (if applicable)
- [ ] Feature flags configured (if applicable)
- [ ] Rollback plan documented
- [ ] On-call team notified
```

CI stands for continuous integration. Two items are conditional: migrations and feature flags matter only when the release includes them. Kwame's change touches neither, so five boxes remain, including writing down the rollback plan and telling the on-call team.